Looking for a migration guide devoted solely to Claude Mythos 5.2 turns up nothing among the four guides on Claude Platform, because that model's migration is documented alongside another model's. Anthropic pairs it with Claude Fable 5.2. To find the instructions for moving from an earlier Claude version to Claude Mythos 5.2, open the document called "Claude Fable 5.2 and Claude Mythos 5.2 migration guide".